`claude-code-` followed by eight characters is the name pattern of a profile that belongs to a `CLAUDE_CONFIG_DIR` directory. When `CLAUDE_CONFIG_DIR` is set and that directory has such a profile of its own, Claude Code and the Claude Agent SDK don't follow the profile resolution of the Anthropic CLI (`ant`). Both conditions have to hold. In any other case, the two tools honor the same resolution that `ant` uses for profiles created by `ant auth login`.